**Every effort level scored the same in my Claude API test. So higher effort is a waste, right?**

Look at what was in your sample before concluding that. Effort curves, meaning pass rate and cost plotted across `output_config.effort` levels, are flattest on easy tasks. A sample made up only of easy requests can show no difference and so understate what higher effort is worth. The hard tail of a workload is where higher effort earns its cost.

Add at least one case you already know is difficult, such as a bug that has tripped up your agent before, and rerun the sweep. If the levels still tie with that case included, the flat result carries more weight.